**Deciding whether a failed batch request can be resent as is**

Some failures in a Claude API Message Batch aren't caused by the request. When the trouble was at Anthropic, the app can place the identical request in a new batch with no edits. Other failures call for investigation: with `not_found_error`, `billing_error` or any further type besides `invalid_request_error` (which requires correcting the request), find out what the error means and review both the request and the account settings before trying again. The two error types that signal an Anthropic-side problem are `api_error` and `overloaded_error`.